While chatting with Claude Code about a stylesheet, Camille sees an approval request pop up for a shell command unrelated to the conversation. She'd like to refuse it but fears killing the test-fixing job Claude delegated a few minutes earlier.

The request comes from a background subagent, a helper working in its own context window. Claude Code runs subagents in the background by default, apart from certain cases that run in the foreground. A background subagent surfaces its permission prompts in the main session, and each prompt names which subagent is asking, so Camille can tell where this one originated. Pressing Esc denies that one tool call without stopping the subagent.

Foreground subagents work differently: they show the same permission prompts she would see in the main conversation, at the moment each tool call happens.